The developer of a recipe-planning agent logs "summary failed" whenever the Claude API returns an empty summarizing response, and the dashboard gives no hint of the cause.

With on-demand compaction (beta `compact-2026-09-04`, field `"compaction": {"type": "summarize"}`), the server normally returns a signed `compaction` block holding the summary. A response without one is a 200 with empty `content`, and its `stop_reason` is the summarization call's own. Five values are possible:

| `stop_reason` | What happened |
|---|---|
| `max_tokens` | The summary was cut off |
| `model_context_window_exceeded` | There was no room for the summarization prompt |
| `refusal` | The call ended in a refusal |
| `tool_use` | The call ended in a tool call |
| `end_turn` | The call produced no text |

Logging this value next to each failure separates a small output allowance from an overfull context, and it tells the agent whether to resend with more room, resend fewer messages, or carry on without a summary.